**Does the kind of `transcripts_storage` error decide whether I can leave the field out?**

*Our Claude Admin API attach request for Enterprise Frontier Safeguards (beta) sends both `safeguards_storage` and `transcripts_storage`. The 400 error concerns the second. I assumed only certain failures allow a smaller request.*

You can send the same request without `transcripts_storage` whichever error refused the bucket in that field. If Anthropic accepts the smaller request, only `safeguards_storage` is attached. The original failed check changed nothing, so `safeguards_storage` wasn't attached by the first attempt.

Acceptance isn't guaranteed. The request may return `transcripts_storage_required`, and then you have two options: use a bucket that can receive Transcripts and Safety Cases, or contact your Anthropic account team.